Students working on a differentiated science worksheet see "Check your thinking" where a teacher would say sensemaking frame, and their organizers are labeled "Claim / Evidence / Reasoning" where a teacher would use the abbreviation CER. The two teacher terms, "CER" and "sensemaking", are not to be used as labels anywhere on the printed page. The rule is one of the instructions that Anthropic's `k12-lesson-differentiation` skill gives Claude for writing worksheets.